Free, plus and pro tiers are planned for a screenwriting feedback site that today runs entirely on the legacy Claude Opus 5.5. The developer would like a cheaper model behind the free tier but worries that it could not take in as much script.

Across the current Claude lineup, size limits are not what separates the models. All four have the same 1M-token context window and 128K maximum output (on the synchronous Messages API) as Claude Opus 5.5. Base prices per million tokens differ:

| Model | Input | Output |
| :---- | :---- | :---- |
| Claude Fable 5.2 | $8 | $40 |
| Claude Opus 5.6 | $4 | $20 |
| Claude Sonnet 5.6 | $2 | $10 |
| Claude Haiku 5.5 | from $0.10 | from $0.50 |

She can assign a model to each tier by price. The Claude Haiku 5.5 figures are starting prices, so she should confirm them against the full price list.